**Is there sample code for a Claude browser driver?**

*Any official example of a driver for the SDK browser toolset? Can I ship it as is?*

An example exists, but it isn't production code, so treat it as reading material. It lives in the `browser-toolset` directory of the `anthropics/claude-quickstarts` GitHub repository:

`https://github.com/anthropics/claude-quickstarts/tree/main/browser-toolset`

The example is a minimal driver, in Python and TypeScript, for the browser toolset class that those two Claude SDKs offer in beta. A driver here is the code that operates the browser for Claude's browser use tool. This one controls Chromium through the Chrome DevTools Protocol. If you'd prefer not to write your own driver, the SDK toolsets also let you start from a partner's.